**A dependency auditor that wants a set reasoning budget**

An engineer maintains a tool that reviews a project's third-party packages using Claude Mythos Preview. For deep audits he wants to specify a token allowance for reasoning, and for quick scans he wants no reasoning at all.

The first wish is possible. Of the Claude models with thinking always on, Claude Mythos Preview is the only one that accepts extended thinking, sent as `thinking: {"type": "enabled", "budget_tokens": N}` with his number for `N`. The second is not: `thinking: {"type": "disabled"}` gets a 400 `invalid_request_error` from the Claude API:

```text
"thinking.type.disabled" is not supported for this model. Thinking defaults to adaptive mode when not specified; use "thinking.type.enabled" with "budget_tokens" for extended thinking.
```

For quick scans, he omits `thinking`, which gives adaptive mode, and lowers the effort level to reduce cost or latency.